**Server-tool cache writes and the TTL breakdown**

Server tools such as web search add a prompt-cache write of their own on the Claude API. When a request already uses caching, a 5-minute write is inserted automatically after the tool results, at a position the developer did not mark with `cache_control`. This is expected behavior and does not invalidate anything. To see how the written tokens divide by time to live (TTL), read `usage.cache_creation`, which splits `cache_creation_input_tokens` into `ephemeral_5m_input_tokens` and `ephemeral_1h_input_tokens`.